**How tres-report-create presents the download link**

The `tres-report-create` skill in the TRES Finance plugin for Claude Code forbids pasting a report's raw presigned URL into chat, calling it "long, ugly, and full of credentials". Claude instead renders a clickable markdown link with short, human anchor text and the full URL as the target:

```markdown
[Click here to download your report](<the full presigned link>)
```

Claude also mentions that the link is presigned and expires after a limited window of about 24 hours.